# Glossary: identifiers and fields of the ZDR eligibility list

Platforms that offer zero data retention (ZDR) to their end customers can check them against a list that Anthropic publishes through the Claude API. These terms come up in that work.

**Version.** One release of the list: a single complete CSV file. The list changes over time, so end customers who found no match deserve another check when a new version appears.

**`elst_` ID.** A version's identifier, such as `elst_011CZkZEw1jJdr7oATSiWoB2`. Record it with the date and result for each end customer checked, because marking an end customer as eligible requires it.

**`efs_edc_20261119`.** The policy passed when looking up the newest version in Python: `client.beta.user_profiles.eligibility_lists.list(policy="efs_edc_20261119", limit=1)`.

**`platform-efs-attestation-2026-11-05`.** The beta that both the listing and download requests need. The SDK and the CLI send it for you.

**`download`.** The second request, `client.beta.user_profiles.eligibility_lists.download("elst_...")`. Save its result with `.write_to_file("eligibility_list.csv")`.

**`data` and `next_page`.** The top-level fields of the listing response. Each item in `data` has `type` (the value `eligibility_list`), `id`, `policy`, `file` and `created_at`.

**`size_bytes` and `sha256`.** The two members of `file`. Compare them with the downloaded CSV before using it; if either differs, download the whole file again.

**`legal_name` and `domains`.** The CSV's two columns, under a header row. Semicolons divide several domains, and the field is empty for some companies.

**Match.** A hit on the list. It doesn't turn on ZDR by itself: the platform still marks the end customer as eligible and separates their traffic. The end customer has nothing to do.